**Phone photos that cost more than expected**

A plant identification app forwards users' photos to the Claude API at full camera resolution. The question is simple, the picture shows a single leaf, and the input bill is still high.

Claude vision inputs are tokenized by pixel area, at roughly one token per 28×28 patch. Cost therefore scales with resolution and not with information content: a mostly blank image costs the same as a busy one with equal dimensions.

The developer should downscale before sending, to whatever resolution the task needs. The same advice covers PDFs. A resolution of 1280×720 is a safe default and caps an image near 1,200 tokens, which follows from dividing its 921,600 pixels by the 784 in a patch. The formula is the current one and is worth verifying in the Vision docs, and an eval run will show whether identification accuracy holds at the smaller size.